Some programs want to display a tool call's arguments live, and others only need the finished values. A Claude API stream opened with `tools:` in the Anthropic Ruby SDK serves both. For the live view, fragments come through `stream.each` as `Anthropic::Streaming::InputJsonEvent` objects, each with a piece in `event.partial_json`. For the finished values, `stream.accumulated_message` waits until the stream ends, and the content blocks whose type is `:tool_use` expose the parsed arguments as `block.input`. One stream can supply the two forms in turn: the event loop first, then the accumulated message.

```ruby
calls = stream.accumulated_message.content.select { |block| block.type == :tool_use }
calls.each { |block| puts block.input }
```